`stop_reason: "refusal"` marks a response that a message thread should not be continued from. A message thread is the beta Messages API feature (header `message-threads-2026-08-12`) that holds a Claude conversation on the server between requests. After a refusal, start a new thread with `"thread": {"type": "create"}` and send the conversation with the turn that led to the refusal either left out or rephrased. The SDK's thread helper handles this step on its own.